During a budget meeting at a regional furniture retailer, the finance director sees a proposal to build a text-generating product assistant on the company's existing Amazon cloud account. He asks the engineers what kind of service they would be using and what it would give them.

The service is Amazon Bedrock. Anthropic's announcement of September 28, 2023 describes it as a fully managed service for Amazon Web Services (AWS) customers. It provides two things: secure cloud access to foundation models, and tools for building generative AI applications. The engineers would reach a model through the cloud and use the accompanying tools to build their assistant. Anthropic's model Claude is one they could choose, since the same announcement made Claude generally available on Amazon Bedrock, open to every AWS customer.